**To save effort, could customers who don't qualify for ZDR just stay in the Default Workspace?**

No. When you separate end-customer traffic for zero data retention (ZDR), the Default Workspace shouldn't carry either group, eligible or ineligible. On the Claude API it's open to every user whose organization role allows API access.

Have an organization admin create a dedicated workspace for each group. This applies on the Claude API, Claude Platform on AWS, and Claude Models on Google Cloud (Anthropic managed). A new workspace copies nothing from your other workspaces' settings, so review its spend limits and rate limits before sending traffic. If your company uses US-only inference, check the new workspace's data residency settings as well.